The `vN/change.md` file of a categorization round differs from that of a normal round in `/claude-api hillclimb`. No content diff is recorded, because the Claude-powered app's content was not edited. The file lists bucket counts for the remaining failures instead. The user is told that N of the remaining M failures aren't artifact gaps, and what each cluster needs. Work is then dispatched bucket by bucket, with no single content round aimed at all of them.